After a model produces a thinking block, the content preceding that block might later be altered: a reworded `system` prompt, a modified `tools` list, or an edit to any earlier message. The Claude API looks for such changes across all three areas, and Claude Fable 5.2 and Claude Mythos 5.2 reject a failing request with a 400 error. This test is called the prefix check.